The Cloudflare Worker self-hosted sandbox demo in anthropics/claude-quickstarts lists five prerequisites. It needs Node 20+, a Cloudflare account, the `ant` CLI at version 2.0 or later, and `jq`. The fifth is authentication, which can be met in either of two ways: running `ant auth login` once, or having `ANTHROPIC_API_KEY` exported in the shell.